**What should our CI pipeline run to roll out NetworkPolicy or route edits to an MCP tunnel deployed with Anthropic's Helm chart?**

Routine changes such as routes, replica count or NetworkPolicy use one command:

```bash
helm upgrade mcp-tunnel \
  oci://us-docker.pkg.dev/anthropic-public-registry/charts/mcp-tunnel \
  --version 2.1.0 \
  -n mcp-tunnel \
  -f values.yaml
```

Two details matter in a pipeline. Always include `--version`, or the upgrade may pull a newer chart unexpectedly. Also maintain a complete `values.yaml` and pass it each time instead of relying on `--reuse-values`: Helm's deep-merge behavior can silently fail to remove routes you deleted, leaving them in place. MCP tunnels on Claude Platform are in research preview.